Some chats in a genealogy research service seem to have lost their train of thought. Claude Sonnet 5.6 still replies and no request fails, yet the affected conversations were all started under a different company's account and imported later.

One possible cause is a Claude API rule about thinking blocks, the reasoning that code sends back from earlier turns. The API can drop a block that another account produced if that account is no longer in good standing. The request succeeds, and the model answers without that block's reasoning. On the Claude API, an account means an organization.

To check, read the response's `input_transformations`, which lists thinking blocks the API dropped or let through.

The rule covers requests to Claude Fable and Claude Mythos models, Claude Opus 5.6, Opus 5.5, Opus 5, Sonnet 5.6, Sonnet 5.5, and Haiku 5.5.